No refund request is needed, and no manual cancellation either: about 24 hours after the Team payment clears, Anthropic issues a prorated amount for the unused part of the old billing period, and the bank may take several further business days to show it. Unused credits purchased from Anthropic directly are also returned. This automatic handling applies when someone with a Claude Pro, Max or Ultra subscription bought directly from Anthropic upgrades in place to the Team plan.